**The person who did our AWS Marketplace sign-up heard nothing when our Claude Platform on AWS organization limit blocked requests. Is email broken?**

That's expected. A notice for an organization spend limit goes only to the organization's **Email recipients**. The recipients depend on what stopped the requests:

- **Tier cap:** the organization's **Email recipients** plus the AWS Marketplace sign-up address.
- **Organization spend limit:** the organization's **Email recipients** alone.
- **Workspace spend limit:** the workspace's **Email recipients**, falling back to the organization's if it has none, plus the sign-up address.

To include that person, add their address to **Email recipients** under **Organization limit** in the Claude Console. Role-based recipients, such as all admins, aren't offered on Claude Platform on AWS.